**Choosing model and effort with an eval**

An eval on your own tasks is the basis for choosing a Claude model and effort level for latency on the Claude API. Model size and sticker price alone are not enough. In the Claude Cookbook's November 2, 2026 results, Haiku 5.5 at high effort was far cheaper than Opus 5.5 at medium yet 3.9 seconds slower at the 90th percentile. For speed, the Cookbook recommends moving only jobs that need little reasoning to a smaller model.